**Questions and answers on what Brainlabs built with Claude skills**

The media agency Brainlabs created a library of skills, custom automations layered on Claude Cowork. These answers draw on Anthropic's case study of the company.

*Which skills did Brainlabs invest in heavily?*
Two examples are named: an SEO audit skill and a brand skill.

*What went into the SEO audit skill?*
The SEO team refined it across thousands of iterations, and it is built on a context layer drawn from over a decade of agency work. Audit quality used to depend on which strategist did the job. Global CEO Dan Gilbert said the skill "captures the full universe of what to look for and what good looks like," without relying on any one strategist's memory.

*Is it the only audit skill?*
No. The audit skills number in the dozens, each with its own context layer.

*What does the brand skill make?*
Its outputs are presentation decks, social graphics and one-pagers, which stay on-brand with no designer in the loop.

*Can an agent use the library too?*
Yes. Get Stuff Done is a task agent that works tickets on a Kanban-style Notion board. When a Notion agent judges a task complex enough, it applies the tag "Claude," and the managed agent takes over. It combines the skills library with connectors to Slack, Google Calendar and other platforms to produce PowerPoints, research documents and similar outputs. Managing the Cowork rollout was among the internal projects that Brainlabs gave it.

*How does Brainlabs know which skills matter?*
The analytics API shows the team which skills are actually getting used inside chains of thought. The aim is a library that grows on evidence rather than enthusiasm.